**Reviewer's checklist: Study Design in a protocol built on the NIH/FDA template**

This checklist is for reading a draft protocol against FDA-Clinical-Protocol-Template.md, which comes with the clinical-trial-protocol skill in Anthropic's anthropics/healthcare GitHub repository. The template holds that a trial's scientific integrity and the credibility of its data depend substantially on the trial design, which Section 4 describes.

**Consistency (Section 4.1, Overall Design)**
- Does the design description agree with the Protocol Synopsis in section 1.1?
- Does it agree with the Protocol Schema in section 1.2?

**Cross-references from Section 4.1**
- Are dose escalation or dose-ranging details contained in Section 6.1.2, Dosing and Administration?
- If an interim analysis is planned, is it noted, with a reference to Section 9.4.6, Planned Interim Analysis?
- If the study is stratified, is the planned stratification identified, with a reference to Section 9.4.7, Sub-Group Analyses? The template's examples of stratifications are sex, race/ethnicity, age and dose.

**Control and design (Section 4.2, Scientific Rationale for Study Design)**
- Is there a rationale for the type and selection of control, such as placebo, active drug, dose-response or historical?
- Is the study design itself justified, for example non-inferiority as opposed to superiority?
- Are known or potential problems with the chosen control group discussed in light of the specific disease and intervention(s) being studied?

**Dose (Section 4.3, Justification for Dose)**
- Is the route of administration justified?
- Is the planned maximum dosage justified?
- Is the dosing regimen justified, including the starting dose?
- Do these justifications cover both the study intervention(s) and the control product(s)?